**Decision guide: upgrading a classic Claude project**

When redesigned Claude projects reached Team and Enterprise plans in beta on November 30, 2026, existing projects were renamed classic projects. These are folders that group chats with files and instructions, in which the member starts each chat. The questions below help settle whether to upgrade one.

**1. Is an upgrade required?** No, it is optional. Classic projects keep working as before, members can still create them, and they share one list with the new kind.

**2. Does the organization have redesigned projects at all?** Some don't. Organizations without access include those with the HIPAA-ready configuration, zero data retention (Claude Code included), customer-managed encryption keys, some custom data retention settings, or access to Claude through a third-party provider such as Amazon Bedrock.

**3. Can the organization upgrade?** Organizations with custom data retention can't upgrade at launch.

**4. Who created the project?** Only the member who created a classic project can upgrade it.

**5. Is the project eligible?** Shared projects can't be upgraded, and neither can some others.

**6. Can the step be reversed?** Partly. The upgrade archives the original project, and the archive can be restored later. Work done in the new project doesn't move back to the restored one.

**7. What happens to tags?** On Enterprise, where project tags such as cost codes are in beta, projects upgraded after November 30 keep their tags. A new project's creator can add tags to it, with some limits.